Does the code have to set a `role` field when it puts a question to Claude? That depends on the Anthropic SDK language. In the PHP and Ruby quickstarts it does: each passes a `messages` list whose entry pairs `role` = `user` with a `content` string, such as `['role' => 'user', 'content' => 'Hi']` in PHP or `{role: "user", content: "Hi"}` in Ruby. In the Java and Rust quickstarts the role is part of a function name instead. Java calls `.addUserMessage("Hi")` on the `MessageCreateParams` builder, and Rust writes `let question = MessageParam::user("Hi");` and then `.messages([question])`.